**Q: Has any named customer reported results from using Bluenote's Claude-powered agents?**

Guardant Health, a precision oncology company, has integrated Bluenote's AI agents across key operations. Kenny Speer, its Vice President of Bioinformatics Software Engineering, described the results in Anthropic's case study on Bluenote. On documentation, he said: "Bluenote's AI agents powered by Claude generate first drafts of critical documents in minutes rather than days, while intelligently flagging areas that need human expert review." On lab work, he said: "In lab operations, our QC agents have boosted specialized workflow efficiency by 40-50%." QC stands for quality control.